A receipt-scanning feature in a bookkeeping app inherited its prompt from a larger assistant, including sections on payroll and tax deadlines that scanning never touches. It also forwards each receipt photo at whatever size the camera produced. Users wait for the first line of extracted data.

Two trims on the Claude API address this. The first is to remove the parts of the prompt the task doesn't use, here the payroll and deadline sections. The second is to send images at the resolution the task needs, which for a receipt means enough detail to read the amounts.

Both reduce uncached input tokens, which add to time to first token (TTFT) on every call that sends them. Both also change what the model sees, so an eval should confirm that extraction stays accurate. Edits to `system` or `tools` belong between conversations.